Preparing a Dynamic Application Security Testing (DAST) scan in NightVision can involve creating a target, setting up authentication through Playwright, headers or cookies, managing projects, and marking scope exclusions. Complex workflows may also call for recorded HTTP traffic. Help with all of these steps comes from Scan Configuration, one of four core skills in the NightVision plugin on the Claude plugin marketplace.